**Q: Who looks after an individual MCP SDK, and how do they get that job?**

Maintainers do, under SEP-932, the Model Context Protocol (MCP) governance proposal created on 2025-07-08. It made Maintainers responsible for specific components of the project, such as SDKs or documentation. They are appointed by Core Maintainers, the level above them in the hierarchy.

The role comes with write/admin access to the Maintainer's own repositories, and Maintainers may establish processes specific to their component. Their authority has a limit, because Core Maintainers can veto a Maintainer decision by majority vote. SEP-932, where SEP means Specification Enhancement Proposal, has Final status and is a historical record, so changes made after finalization are not shown in it.